Rocket Lawyer is a plugin listed in the Claude marketplace at claude.com/marketplace/plugins/rocketlawyer. Its listing carries the description "Attorney access for contract reviews & legal protection". The plugin connects a person working in Claude with Rocket Lawyer's network of attorneys to talk a legal matter through. The listing names three kinds of need it covers: a quick question, a complex situation, or a document that needs a closer look.